An agent at a courier company books pickups through a custom tool that the company's backend answers. One day the carrier's system hangs and the call stays open. The developer ends it by hand, and the agent then calls the tool again, which books a second van for the same parcel.

Two habits address this in a Claude Managed Agents session with async tools (beta, header `managed-agents-2026-04-01`). First, the client sets its own time limit for each call that its code answers and ends the call when the limit passes. Second, the client makes a repeated call safe, because the agent might call the tool again after a call is ended. For the courier, the booking code could check whether the parcel already has a pickup before it creates a new one.